**Deciding who can use which connector tools in Claude**

An organization that wants different groups of members to have different access to connectors in Claude, down to particular tools on a connector, can set this up on an Enterprise plan. Admins pick, role by role, the connectors that members may reach and the specific tools within each one that they may use. The mechanism for this is the custom role, whose scope on Enterprise plans includes connectors.